**Questions and answers about Anthropic's xlsx skill**

*What does the skill depend on?*
It relies on three preinstalled pip packages, `openpyxl`, `pandas` and `markitdown`, and on LibreOffice (`soffice`). Claude is told to install a package only when an import fails or the command is missing. For sandboxed environments, LibreOffice is auto-configured via `scripts/office/soffice.py`.

*May Claude use `XLOOKUP` or `FILTER`?*
No. The skill rules out `XLOOKUP`, `XMATCH`, `SORT`, `FILTER`, `UNIQUE` and `SEQUENCE`. The LibreOffice in the runtime cannot evaluate them. A LibreOffice that can evaluate them fills just the top-left cell of the result, since openpyxl-written files carry no spill metadata. The substitutes are `INDEX`/`MATCH` for lookups and Python for sorting, filtering and de-duplicating before cells are written.

*Can one openpyxl load show both formulas and values?*
It cannot. The default `load_workbook` call gives formula strings without values, and `data_only=True` gives cached values without formulas, so reading a model takes two passes. Saving the `data_only=True` workbook turns every formula into a literal for good.

*What else can a save destroy?*
An uploaded workbook loses its text boxes, shapes and slicers. Claude is instructed to search `xl/drawings/` for `<xdr:sp ` (space included) and look for an `xl/slicers/` part first, and then, on finding either, to tell the user or edit the sheet XML directly.

*Will a malformed workbook be corrected on save?*
Nothing mends it. A number format with an unclosed quote (`'0.00 "USD'`), a defined name that starts with `=`, and duplicate or empty table headers are all saved as written, and Excel may offer to repair the file.